**The watermark in a Claude for Government Compliance API polling run**

The watermark is the saved time from which a collector starts its next poll of the Claude for Government Compliance API. A typical run passes it as `since`, forwards every event returned, and while `has_more` is true requests the next page with `after_id` set to the previous response's `last_id`. Once all pages are drained, the watermark moves to one hour before the newest `created_at` seen, since an event can reach the feed after a newer one.

```http
GET https://<claude-for-government-host>/gateway-api/v1/compliance/activities?since=<watermark>&limit=500
x-api-key: <your-compliance-api-key>
```